**`vault_ids` in Claude Managed Agents**

`vault_ids` is the field that makes a vault available to an agent in Claude Managed Agents (beta). A vault is the place where every secret the agent uses should be stored. You pass the vault's ID in `vault_ids` when you create a session or a deployment. The name varies by SDK: `vaultIds` in Java, `vaultIDs` in PHP, `VaultIds` in C# and `VaultIDs` in Go. Keys go in the vault and stay out of system prompts, agent definitions and messages.